Thinking step by step is taught in the sixth chapter of Anthropic's GitHub prompting course, under the title Precognition. Around it sit Separating Data from Instructions (Chapter 4), Formatting Output & Speaking for Claude (Chapter 5) and Using Examples (Chapter 7). These four chapters, numbers 4 through 7, form the Intermediate level of the Prompt Engineering Interactive Tutorial, written for models that have since been retired.